**Q: MCP tool descriptions have a length limit in Claude Code. Adjustable?**

Yes, since Claude Code 2.1.280. The cap is 2,048 characters, and it covers two kinds of text: MCP tool descriptions and MCP server instructions. That release added an environment variable for changing it:

```
CLAUDE_CODE_MAX_MCP_DESCRIPTION_LENGTH
```

Keep the scope in mind before setting it. The variable changes the cap for every MCP server in the session, so a limit you choose with one server's long descriptions in mind also governs the tool descriptions and instructions of all the other servers in that session.